**Month-end close: what does Payhawk's Claude plugin help with?**

It helps finance teams find what is holding up the close and fix expense coding. Payhawk's listing in the Claude marketplace says teams can close the month without hopping between screens. It names four things they can look for through Claude: close blockers, uncoded or unexported items, failed exports and missing documents. Finance staff can also review and recode expenses through the plugin. Recoding is a write, and Payhawk limits the plugin's writes to what the user could already do in the Payhawk app. Payhawk is a spend management platform, and the plugin works only with an active Payhawk account.